The Skills API (`/v1/skills`) falls outside Skill content scanning, the automated security check that Claude Enterprise offers for custom Skills in claude.ai and Claude Cowork. Skills uploaded through it, including from the Claude Console, aren't scanned, so Claude API deployments should rely on the review checklist and version pinning. Scanning also doesn't apply to organizations with certain data handling configurations, such as customer-managed encryption keys (CMEK), zero data retention (ZDR) or HIPAA readiness.